**Matching a Claude Tag Bundle's write-access changes to GitHub repositories**

A repository name in a Claude Tag Activity Feed event can be stale, which makes the GitHub ID the value to match on. When a Bundle's write access changes, take the IDs from `repo_ids_added` and `repo_ids_removed`; the names are in `repos_added` and `repos_removed`. Check `repos_truncated` as well, since `true` means a long list was cut. If access changed in two GitHub organizations, there are two items to read. They sit in the `github_access_changes` field of `ccr_agent_proxy_profile_updated`. Only Claude Enterprise organizations can use the Claude Tag API, which is in beta.